Precision is the upside of the literal way Claude Sonnet 5 interprets prompts. The model does not infer requests that were never made or quietly stretch an instruction to other items. As a result it generally performs better in three settings: API use cases with carefully tuned prompts, structured extraction, and pipelines where the developer wants predictable behavior.